During a handover at a ski-resort booking startup, the new backend developer finds several different model name strings scattered through the code. She can't tell which ones point to a fixed version of a Claude model and which are shorthand, and she doesn't want to standardize them blindly.

Claude Platform's "Model IDs and versioning" page is written for this question. It explains how model IDs, aliases, and pinned snapshots work, and it lives at https://platform.claude.com/docs/en/about-claude/models/model-ids-and-versions.

Platform is one more reason the strings can differ. Claude Sonnet 5.6 is `claude-sonnet-5-6` on the Claude API, Microsoft Foundry, Claude Platform on AWS, and both the Google managed and Anthropic managed versions of Claude Models on Google Cloud. On Amazon Bedrock (bedrock-runtime) its ID is `global.anthropic.claude-sonnet-5-6`. After reading the versioning page, she can sort each string in the codebase and decide what to keep.